"What changed on Anthropic's side since we built this?" The question came from the tech lead of a beekeeping supply store, whose product-description writer calls the Claude API and is about to move from an earlier Claude version to Claude Sonnet 5.6. His teammate had proposed saving old responses and comparing them with new ones to guess at the differences.

Guessing isn't needed to learn about changes to the interface. Updates to the Claude API are recorded in the Claude Platform release notes, and reviewing them is one of the recommended steps when a developer needs help during a migration. The teammate reads the release notes for API updates and follows the "Claude Sonnet 5.6 migration guide" for the model change itself. When a question concerns detailed specifications instead of recent updates, the API overview is the place to check.